All of Anthropic's investigation requests land in one low-priority channel at a customer-survey company. The operations lead wants to know right away when Anthropic has already acted on something before asking the team to look.

The Safety Case file in Enterprise Frontier Safeguards (beta) on Claude Platform records this. A Safety Case is a request to investigate a set of messages, and its `enforcement_action` field is either `null` or an object whose `type` names an action that Anthropic took before it sent the case. Alert on any value other than `null`, rather than on a list of particular types.

```python
import json

with open("case.json") as f:  # local copy of review-cases/<id>.json
    case = json.load(f)

action = case["enforcement_action"]
if action is not None:
    print("ALERT", case["id"], action["type"])
```

The team swaps the `print` in this Python check for its own paging call.